**When an upload tool should return `-32602`**

JSON-RPC error `-32602` is the right answer from an MCP connector when Claude's follow-up call in a file upload carries a `requestState` that the server never issued, that has expired, or that was already used. The same error applies when the tool name, user, or arguments differ from those recorded, with arguments compared as JSON values so that reordered members or differently written numbers still match. These are the first two checks on the second call in the experimental MCP File Uploads and Downloads extension. Receiving that call, which adds `requestState` to `params`, is no evidence the file was delivered.